A tenant administrator in Claude for Government is not limited to one organization's admin portal: any organization in the tenant can be opened there. If the tenant contains more than one organization, the administrator needs a way to pick the one to work on. The control for that sits at the top of the admin view and is called the organization switcher.